Attribution modeling, trend analysis and optimization frameworks are measurement topics that Anthropic's Marketing plugin keeps together in a single skill. That skill also holds reporting templates and the key metrics for each marketing channel. Among the five skills that the plugin includes, the one with this content is named `performance-analytics`.